**When a single response needs about 200k tokens**

A 200k-token response is beyond the 128K synchronous Messages API limit of Claude Haiku 5.5. Outputs as long as 300k tokens become possible when the job goes through the Message Batches API on a supporting model: Claude Sonnet 4.6, Claude Opus 4.6, Claude Opus 4.7, Claude Opus 4.8, Claude Sonnet 5, Claude Opus 5, Claude Sonnet 5.5, Claude Opus 5.5, or Claude Haiku 5.5. The feature is in beta, and the header that enables it is `output-300k-2026-03-24`.